**Migration checklist: batch request builders on `anthropic` Python SDK 1.x**

Each request sent through `messages.batches.create()` has a `params` dict, described by a TypedDict. Work through these items for every function that builds one when upgrading from 0.x.

**1. Confirm the model is still served on its platform.** If a request sets `temperature`, `top_p` or `top_k` and pins a retired model, select the replacement first. Whether the setting lives on depends on that choice.

**2. Look for sampling keys.** The 1.x TypedDict no longer lists the three keys, and a type checker flags them. At runtime the SDK still forwards them, so the model's rule applies. Claude Opus 4.7 and later answer with a 400 whenever one is present, default value included, which makes deletion mandatory for those models. A key may stay when the request depends on it, the model accepts it (Claude Sonnet 4.6, for example) and the API version is `2023-06-01`.

**3. Look for `output_format`.** Batch params no longer have this parameter. The same removal applies to `beta.messages.create()` and `beta.messages.count_tokens()`.

**4. Put the schema under `output_config`.** The old dict becomes the value of `format`. Where `output_config` already exists, merge into it.

In this example, `Order` is a Pydantic model and `effort` is a variable holding the project's existing setting:

```python
params = {
    "model": "claude-opus-5-6",
    "max_tokens": 256,
    "messages": [{"role": "user", "content": text}],
    "output_config": {
        "effort": effort,
        "format": {"type": "json_schema", "schema": Order.model_json_schema()},
    },
}
```

The dict carries no sampling key, because `claude-opus-5-6` falls under the rule for Opus 4.7 and later.